**Decision guide: giving Claude Code SessionEnd hooks more time**

Hooks on Claude Code's `SessionEnd` event run as a session closes. By default each gets 1.5 seconds, a limit that applies on exit, on `/clear`, and on switching sessions with interactive `/resume`. Two clocks are involved: each hook's own timeout, and an overall budget for the event. There are two controls, and they affect those clocks differently.

**All your hooks finish well within 1.5 seconds.** Change nothing.

**One hook in your settings files is slow.** Set `timeout` in that hook's configuration. Claude Code lifts the overall budget to match the highest per-hook `timeout` found in your settings files, up to 60 seconds. The other hooks are unaffected: one that has no `timeout` keeps the 1.5-second default.

**Several hooks without their own `timeout` all need longer.** Set the environment variable `CLAUDE_CODE_SESSIONEND_HOOKS_TIMEOUT_MS`, measured in milliseconds. It overrides the budget explicitly, and its value also serves as the timeout for each hook that doesn't define one. For a 5-second budget:

```bash
CLAUDE_CODE_SESSIONEND_HOOKS_TIMEOUT_MS=5000 claude
```

**The slow hook comes from a plugin.** A timeout set on a plugin-provided hook doesn't raise the budget, so the automatic adjustment won't come from there. The environment variable is the explicit way to set the budget.

**You run a version older than v2.1.268.** In those releases the environment variable raised only the overall budget, and Claude Code still canceled a hook without its own `timeout` after 1.5 seconds. Give each slow hook a `timeout` of its own.

| Control | Overall budget | Hooks with no `timeout` |
| :- | :- | :- |
| Per-hook `timeout` in settings files | Rises to the highest value, up to 60 seconds | Stay at 1.5 seconds |
| Environment variable, v2.1.268 and later | Set to the value | Use the value |
| Environment variable, before v2.1.268 | Raised | Canceled after 1.5 seconds |